OAuth is the authentication method used when Claude Code connects to Atlassian products through Atlassian's agent-first marketplace plugin. A lightweight command-line interface (CLI) takes care of that authentication. The plugin installs this CLI, and its listing states that "no binary is bundled in the plugin itself." The plugin that works this way is Atlassian Teamwork Graph CLI.